**Which import paths does a TypeScript MCP SDK 2.0.0 server start with?**

After `npm install @modelcontextprotocol/server zod`, the first lines of a Model Context Protocol (MCP) server's `src/index.ts` draw on three module paths. In the TypeScript quickstart, written for SDK version 2.0.0 or higher, the path `zod/v4` supplies the `z` namespace used to define schemas such as the tools' output schemas. The path `@modelcontextprotocol/server/stdio` supplies `serveStdio`, and the bare package path `@modelcontextprotocol/server` supplies `McpServer`.

```typescript
import { McpServer } from "@modelcontextprotocol/server";
import { serveStdio } from "@modelcontextprotocol/server/stdio";
import * as z from "zod/v4";
```